**Q: I set `inferenceSessionLifetimeSec` expecting Claude Desktop to log people out of our LLM gateway when the time is up. They're still signed in. Bug?**

That's the intended behavior. Claude Desktop uses `inferenceSessionLifetimeSec` only to time a re-authenticate banner, and it doesn't sign anyone out when the key's time runs out.

The real limit belongs at your identity provider. Set one there that applies to refresh tokens and counts from the moment the user signs in.

Then set `inferenceSessionLifetimeSec` to the same length of time, expressed in seconds. Users see the banner before they reach the provider's limit. The provider enforces how long the gateway sign-in stays valid, and the key supplies the advance warning.